**Content without accessibility nodes**

Accessibility nodes are often missing or useless for four kinds of content met by Claude's browser use tool (`browser_toolset_20260801`): canvas-rendered interfaces, embedded video or remote-desktop surfaces, heavily virtualized lists, and elements inside cross-origin iframes. With no useful node to reference, supported models such as `claude-opus-5-5` inspect the page through `screenshot` and `zoom` and click by viewport coordinate. Your application's executor, the code that runs these calls, determines which frame a given coordinate lands in.